# How the Anthropic SDK finds a configuration profile

A profile is a named configuration file read by both the Anthropic SDK and the `ant` CLI. It lets a team ship Workload Identity Federation (WIF) parameters inside a container image, or move between environments, with no code change. WIF exchanges a JWT from your identity provider for a short-lived Anthropic access token.

Loading a profile involves two lookups: where the files live, and which profile is active.

**The directory.** The SDK looks first at `$ANTHROPIC_CONFIG_DIR`. After that it uses the operating system's location: `~/.config/anthropic` on Linux and macOS, and `%APPDATA%\Anthropic` on Windows. This location is written `<config_dir>` below.

**The profile name.** Three sources are tried in order:

1. The `$ANTHROPIC_PROFILE` environment variable.
2. The contents of `<config_dir>/active_config`, a file with a single line.
3. The literal name `default`.

Two commands write `active_config`. One is `ant profile activate <name>`. The other is `ant auth login`, which writes it when the login names a profile or when the file does not exist yet.

As an example, consider a Linux machine where neither environment variable is set and `~/.config/anthropic/active_config` contains `staging`. The active profile is `staging`. Exporting `ANTHROPIC_PROFILE=production` changes the answer to `production`, because the variable ranks above the file.

This name resolution is shared beyond the SDK and the CLI. Claude Code and the Claude Agent SDK follow the same order, so a federation profile configured once also authenticates those two tools, and neither needs additional setup.